# Choosing a breakdown for Claude Tag spend

Claude Tag is the Claude product in Slack. The legacy Claude Enterprise cost report, `GET /v1/organizations/analytics/cost_report` (Claude Enterprise plan, `read:analytics` API key scope), can split Slack spend three ways. Each response field is populated only when its name is in `group_by[]`. New integrations belong on `GET /v1/organizations/analytics/cost`.

**To learn what kind of activity costs money, group by `claude_tag_category`.**

- `engaged`: a person addressed Claude in a channel or thread
- `proactive`: Claude responded without being addressed
- `scheduled`: a scheduled routine ran
- `monitoring`: Claude was watching a channel it was asked to monitor
- `dm`: direct messages with Claude

Usage that is not Claude Tag has a null category. More categories may be added over time, so code should tolerate values outside this list.

**To learn who drove the spend, group by `claude_tag_user_id`.** The value is a Slack user ID such as `U0123ABCDEF`, not a claude.ai user ID. It is null outside Claude Tag, and also for Claude Tag usage that is not attributed to a single user, such as `monitoring` and `proactive` usage that Claude initiated. The per-user rows can therefore add up to less than the Claude Tag total. This dimension cannot be combined with `group_by[]=rbac_group_id` or with the `rbac_group_ids[]` filter, so team-based views need a separate request.

**To learn where the spend originated, group by `slack_channel_id`.** A null channel has three possible causes: the usage happened outside Slack, it is Claude Tag usage with no channel recorded, or it was recorded before channel attribution was enabled. A null channel does not prove that the usage was unrelated to Slack.